Rate limits on dreams in Claude Managed Agents are the default ones, and they apply to creating dreams. That arrangement holds while the feature is in research preview. A dream is a background job in which Claude reads an agent's memory store together with earlier session transcripts and outputs a new, deduplicated store. Developers whose workloads call for higher limits than the defaults request them by contacting Anthropic support at support.claude.com.